**`get_next_page()` guarded by `has_next_page()` (Anthropic Python SDK)**

`get_next_page()` retrieves the page that follows the current one in a Claude API list result. The manual paging pattern in the Anthropic Python SDK calls it after `has_next_page()` confirms that more results exist.

```python
first_page = await client.messages.batches.list(limit=20)

if first_page.has_next_page():
    next_page = await first_page.get_next_page()
    print(len(next_page.data))
```

Two calls are awaited with the async client: the list call and `get_next_page()`. The printed number is the count of items on the second page. For the synchronous client, the code is identical once both `await` keywords are removed.